An error message that never names its real cause can appear after a Claude conversation has been summarized with on-demand compaction, a Claude API beta. The request opens with the returned summary block, and the API answers with a 400 stating that `compaction` is not among the content block types it expects. The cause is a missing beta header on that request. The same oversight on the compaction request itself is spelled out as `requires anthropic-beta: compact-2026-09-04`. Every request that carries the block needs the `compact-2026-09-04` header.